**Giving Claude an instruction that expires**

Some instructions are meant for one moment in a conversation, such as asking an agent to report what it is doing. On the Claude API, an instruction can be limited so that it holds only until the next user message arrives. The developer adds an object to `messages` in this shape:

```json
{"role": "system", "content": "...", "clear_at": "next_user_message"}
```

The `clear_at` value names the point where the instruction ends. This kind of entry is called a turn-scoped system message, and Anthropic's Python example that uses it lists the beta `mid-conversation-system-clear-at-2026-08-21` in the request.